**Is `actor.email` still the join key for per-user cost reports?**

*We match Claude Enterprise Analytics API usage rows to our team roster on `actor.email`, and we loop over `summaries` for activity numbers. I'm about to send `anthropic-version: 2026-10-21`. Anything to touch?*

Both need an edit. On API version `2026-10-21`, per-user usage and cost reports from the Claude Enterprise Analytics API give the address as `actor.email_address`, and `actor.email` is gone. Activity summaries arrive in `data`, and `summaries` is gone as well. Neither removal produces an error, so a join on the old field could quietly match nothing. Newer SDK and CLI releases send this version by default, which means SDK-based jobs need the same two changes once they upgrade.